**Worked example: a long-running Claude API agent gains an MCP toolset**

*Situation.* A developer runs an agent on the Claude API. The conversation has gone on for many turns, and much of it is already in the prompt cache. The agent now needs tools that it did not have at the start, and the developer wants to supply them as an MCP toolset while keeping the cache.

*Feature that applies.* Since Anthropic's announcement of September 22, 2026, a beta feature lets a system message placed in the middle of a conversation carry a tool's full definition. A tool's definition can therefore change mid-conversation while the prompt cache is kept.

*Step 1: choose the carrier.* The developer adds a system message at the current point in the conversation and puts a `tool_addition` block in it. That block is what holds the full definition.

*Step 2: choose the headers.* Because the definition here is an MCP toolset, two headers are needed:

```
inline-tools-2026-09-15
mcp-client-2026-09-15
```

The first is the header for the beta feature. The second is the MCP connector's header, and sending it as well is the condition under which the definition in the `tool_addition` block can be an MCP toolset.

*Result.* The toolset reaches the agent partway through its work. Anthropic says that delivering a definition this way lets a long-running agent keep the savings from everything already cached, which in this example means the many earlier turns.

*Variation.* Had the developer been adding a tool that was not an MCP toolset, the same `tool_addition` block would have been used with the `inline-tools-2026-09-15` header.